**Asking Claude about Claude**

Claude can help troubleshoot Claude itself, in three ways. A user can ask how a feature works, for instance "What does Research do, and when would I use it instead of web search?" A user can get a sharper prompt by saying "Ask me questions about what I'm trying to do, then write me a better prompt." And since Claude reads images, a user can drop in a screenshot of any Claude screen and ask what something does.